A failure reason accompanies a failed canvas subscription in the Zoom Video SDK for Windows only when the canvas is a video one. That case is handled by `onVideoCanvasSubscribeFail`, which passes `fail_reason`, the user and a handle. A failed share canvas subscription supplies the user, the handle and the share action, with no reason argument, through `onShareCanvasSubscribeFail`. Both methods belong to the C++ callback interface `IZoomVideoSDKDelegate`, according to the partner-built Zoom plugin in Anthropic's knowledge-work-plugins repository.

```cpp
virtual void onShareCanvasSubscribeFail(IZoomVideoSDKUser* pUser, void* handle,
                                       IZoomVideoSDKShareAction* pShareAction) = 0;
virtual void onVideoCanvasSubscribeFail(ZoomVideoSDKSubscribeFailReason fail_reason,
                                       IZoomVideoSDKUser* pUser, void* handle) = 0;
```